Spend limit increase requests are one of two resources in the Spend Limits API for Claude Enterprise. Each represents a member asking for a higher spend limit. The resource has four endpoints:

```
GET /v1/organizations/spend_limit_increase_requests
GET /v1/organizations/spend_limit_increase_requests/{id}
POST /v1/organizations/spend_limit_increase_requests/{id}/approve
POST /v1/organizations/spend_limit_increase_requests/{id}/deny
```

An admin uses them to list members' requests along with the context needed to make a decision, and then to approve or deny each one.